**How do I tell whether an asset-comps run has finished?**

Check `progress.json`, the required loop-control file of the asset-comps skill in anthropics/life-sciences. It is written after every phase or revision and has four fields: `complete`, `output_file`, `current_phase` and `iteration_notes`. While work is under way, `complete` is false and no output file is named yet:

```json
{
  "complete": false,
  "output_file": null,
  "current_phase": "enumeration",
  "iteration_notes": "[running log of what each phase did and the choices made]"
}
```

A finished run sets `complete` to true, points to the final Markdown output and shows the synthesis phase:

```json
{
  "complete": true,
  "output_file": "competitive_map.md",
  "current_phase": "synthesis",
  "iteration_notes": "[the notes so far, with this phase's added]"
}
```

The value "enumeration" in the first example is just one in-progress phase.